**Q: Half our company is on Google and half on Microsoft. Does Claude for Google Workspace handle Excel and Outlook too?**

No, those belong to a different offering. Claude for Google Workspace (beta) covers Docs, Sheets and Slides. Claude for Microsoft 365 is the one that covers Excel, PowerPoint, Word and Outlook. With a split like yours, teams can use Claude in whichever suite they work in. Anthropic says that the sidebar will feel familiar if an organization uses both suites, which is your situation.